An admin at an insurance broker on Claude Enterprise was asked to let analysts approve reusable queries and show dashboard results to colleagues. He opens the artifact settings and can't find a switch for either one.

He is looking for two Claude Data beta features, Certified queries and Live sharing. Certified queries controls whether users can certify queries so Claude reuses them across the organization. Live sharing controls whether a dashboard can show results from the sharing editor's connection to people in the organization who lack that connector.

Both have their own settings under Data in Templates, in Organization settings > Artifacts, and they are hidden while the Data template is off. He turns Data on first, and the settings become visible. He then enables each one, because both are off by default on Enterprise plans. On Team plans, both are on by default.